**Folders with Code sessions that can’t be imported** is a heading on the last import screen in Claude Desktop on third-party (3P). A Code session whose folder appears under it doesn't move to the new device. Two other kinds also don't move: on Windows, a session whose folder is on a mapped network drive, and a session started without choosing a folder, for which the screen lists no folder. In these cases the user asks an administrator to copy the data.